Dates, modes and user names often need to reach Claude, and their position decides whether the prompt cache survives. Content added at turn 5 leaves turns 1 through 4 cached, while the same value written near the start of the prefix invalidates all that follows. Deliver it through `messages`, as a `{"role": "system", ...}` entry on supporting models such as Claude Opus 5.6, or as user-message text elsewhere. The Claude API's top-level `system` field then remains byte-identical:

```json
"system": [{"type": "text", "text": "<stable core>", "cache_control": {"type": "ephemeral"}}]
```